A backend developer's nightly job, which summarizes admin exceptions for flagged plugins, crashed while reading the scan verdict from one record. The object it expected simply wasn't there.

In the Claude Compliance API (`GET /v1/compliance/activities`), the `claude_plugin_security_scan_override_updated` activity records an administrator allowing a plugin version despite its security scan's verdict, or that allowance being revoked. Its `scan` field is optional and nullable. When present, it is a snapshot of the security scan in effect for the plugin version at that moment, with fields such as `assessment`, `combined_assessment` and `scan_id`. It is null when the version had no scan or the scan's result could not be read, so the job must check for it before reading inside. The snapshot's `scan_id` differs from the event's own `scan_id` when a newer completed scan had replaced the allowed one, or the allowed scan was no longer on record.